**Where to turn off tool-input buffering outside Python and TypeScript**

To have Claude's tool input stream as soon as it is generated in a Go, Java, Ruby, C# or PHP application, look on the SDK type that describes the tool itself. The tool param type carries the eager input streaming field, written to suit each language: `EagerInputStreaming`, `.eagerInputStreaming(true)`, `'eagerInputStreaming' => true` or `eager_input_streaming:`. Ruby developers who define tools by subclassing `BaseTool`, the Tool Runner (beta) approach in that language, declare `tool_options eager_input_streaming: true`.